Whether to proceed with a DMCA takedown or counter-notice when fair use is in question is left to an attorney in Anthropic's claude-for-legal repository. Claude's assigned part is to walk through the four fair-use factors and raise flags, without ruling on the question. The ip-legal plugin's takedown skill, which sets this limit, calls fair use "the paradigmatic uncertain call." It also warns that a notice or counter-notice sent on an assumption is "a one-way door."